# Briefing: Academy Enrollments in the Claude API

**What it is.** The Claude API has an endpoint called List Academy Enrollments, which reports on how the members of an organization are progressing in Claude Academy courses. It returns a list of records known as Academy Enrollments.

**How it is addressed.** The endpoint uses the HTTP `GET` method at this path:

```
GET /v1/organizations/academy/enrollments
```

**Whose records it covers.** The enrollments in the list belong to the organization's members. The path reflects that scope, since it sits under `/v1/organizations/`, followed by `academy` and then `enrollments`.

**What one record means.** An Academy Enrollment ties together a single member and a single Claude Academy course, and it shows that member's progress in that course. The unit of the list is therefore the pairing of a person with a course, rather than the person alone or the course alone.

**Where it is documented.** Anthropic's Claude API reference places List Academy Enrollments among its beta organization endpoints, on a page titled Academy. The address of that page is `https://platform.claude.com/docs/en/api/beta/organization/academy`. The word `beta` appears in the documentation address, while the request path itself begins with `/v1/organizations/` and does not contain that word.